Bad actor mode, which ranks a plant's assets within the breakdown-diagnosis skill of the Claude for Manufacturing plugin, warns against relying on one ranking. A single ranking, it says, hides whichever problem it does not sort by. The problem that hides is the chronic one, "because forty six-minute stoppages disappear next to one eight-hour outage." The mode therefore has Claude rank by total downtime minutes and also by failure frequency.